The **Desktop** toggle in the Claude Code admin settings console decides whether users can access Claude Code in the Claude Desktop app. In Enterprise organizations that have HIPAA enabled, it is off by default, and applying the HIPAA configuration can turn it off. An Owner can turn it on. **Cloud sessions** and **Remote Control** also default to off in these organizations. With the HIPAA configuration applied, an Owner can enable those two once the organization has the unified HIPAA configuration.